`client.beta.sessions.events.list(session.id)` seeds the deduplication set when Python code reconnects to a Claude Managed Agents session (beta). The call runs within the `with` block of the already open stream, and a set comprehension collects each past event's `id`. A live event whose ID is in the set is skipped. Any other ID is added to the set before the event is handled.

```python
with client.beta.sessions.events.stream(session.id) as stream:
    history = client.beta.sessions.events.list(session.id)
    seen_event_ids = {past_event.id for past_event in history}

    for event in stream:
        if event.type == "event_start" or event.type == "event_delta":
            continue
        if event.id in seen_event_ids:
            continue
        seen_event_ids.add(event.id)
        print(event.type)
```